**The `anthropic-workspace-id` header on Claude Platform on AWS**

`anthropic-workspace-id` identifies the workspace in the curl request for the beta Update a Telemetry Destination operation on Claude Platform on AWS. Its value is taken from the variable `ANTHROPIC_AWS_WORKSPACE_ID`:

```bash
-H "anthropic-workspace-id: $ANTHROPIC_AWS_WORKSPACE_ID"
```

Of the three curl forms of this OpenTelemetry destination update, only the AWS one sends the header. The direct Claude API request to `api.anthropic.com` and the Google Cloud (Anthropic managed) request to `claude.googleapis.com` both go without it.